Amara, who tracks her team's token consumption, wants to know how many tokens each dream used and which memory stores it references. She had planned to log this herself at creation time.

Each dream in the example response of the Claude API's beta List Dreams endpoint, `GET /v1/dreams`, already includes these details:

```json
{
  "inputs": [{"memory_store_id": "x", "type": "memory_store"}],
  "outputs": [{"memory_store_id": "memory_store_id", "type": "memory_store"}],
  "output_behavior": {"type": "create_new"},
  "usage": {
    "cache_creation_input_tokens": 0,
    "cache_read_input_tokens": 0,
    "input_tokens": 0,
    "output_tokens": 0
  }
}
```

Both `inputs` and `outputs` are arrays whose entries name a memory store by `memory_store_id`. The `output_behavior` object appears as `create_new`, and `usage` breaks tokens into input, output, cache creation and cache read counts.